`/ppt-template` is a command that comes with the open-source financial services plugins for Cowork, a mode of the Claude Desktop app. It teaches Claude a firm's branded PowerPoint layouts.

```
/ppt-template
```

The command is one of several ways to customize the plugins for a firm. The others are editing skill files, swapping or adding MCP (Model Context Protocol) connectors, and adjusting workflow instructions.